shop-setup is one of the skills in the Xsolla AI Toolkit, a plugin in the Claude marketplace on claude.com. It serves as the orchestrator and entry point for building a complete Xsolla Headless Shop, which its description defines as an AI-assembled storefront made from Login, the Store API and the Headless Checkout SDK. The description also carries the instruction "START HERE" for any request to build a shop end to end.